A platform engineer at a logistics company serves all Claude Desktop settings from a bootstrap server, which hands devices their configuration remotely. He adds a value there to fix which kind of deployment the app uses, and the laptops behave as though he had changed nothing.

The key he is setting is `deploymentMode`, an enum that Claude Desktop v4.16336.0 added on 2026-11-03. It accepts `any`, `3p` or `1p`. Claude Desktop reads it only from device management or from a local configuration file, and it ignores a value served by a bootstrap server. He has to move the value into the MDM profile, under the name `deploymentMode`, or into the local file in this shape:

```json
{
  "authentication": {
    "deploymentMode": "3p"
  }
}
```